An orchestra's librarian has an agent catalogue boxes of scanned sheet music. A watchdog script labels any job "crashed" once progress stops, and it has mislabelled jobs that were merely on hold.

The cataloguing is a dynamic workflow run in Claude Managed Agents (beta). A paused run is in the state named `idle`, and the event reporting it is `workflow_run.status_idle`. Its payload gives the `workflow_run_id` and no reason for the pause. One cause is the session budget, the spending cap set when the session is created. Runs pause on reaching it, and runs that the budget paused resume when it is raised or removed.

The watchdog should show a neutral "paused" on this event without guessing the cause. It can't treat the event's absence as proof of activity or of a crash, since a pause after an interrupt might not send it. A run has finished only when `workflow_run.status_ended` arrives.